**Connecting @claude to a service that has no plugin yet**

Support for a new SaaS service begins with a copy of a plugin directory that already exists. The contributor puts the new name, description and version into the manifest, `.claude-plugin/plugin.json`, then writes a `SKILL.md` that covers connection, core operations, pagination and error handling. Reference docs go under `references/` as needed, and executable scripts go under `scripts/` when they make the skill richer. A new row in the plugins table of the root `README.md` finishes the work. Those six steps are how a plugin is added to anthropics/claude-tag-plugins.